**Signing secret replacement takes effect immediately**

Signing secret replacement gives an organization webhook endpoint (Claude API, beta) a new `whsec_`-prefixed secret, the value your receiver uses to verify delivery signatures. You request it through the Admin API:

```
POST /v1/organizations/webhooks/{webhook_endpoint_id}/regenerate_signing_secret
```

The two secrets never work side by side. From that moment the old one is invalid, and Anthropic signs everything with the new one, including retried deliveries of events from before the change. Load the new secret into your receiver right away.